The IT director of a manufacturing firm buys a research tool built on Claude. His team already runs its own cloud account and would rather handle flagged activity itself than leave it to the vendor. He asks what that choice involves.

It matches the "Your customer manages" option of zero data retention with Enterprise Frontier Safeguards (EFS ZDR), Anthropic's offering for eligible companies and customers. The customer stores safety data in its own cloud account, and its team reviews Safety Cases, which are the potential risks that automated safety monitoring flags. Anthropic says this takes more setup and gives the customer more control.

The vendor's team can see only the Safety Cases, which don't include the customer's inputs and outputs. With this option the customer, here the manufacturing firm, is the party that has EFS ZDR.